**I'm new to this and wondering about the graphs. Can the agent in the "Ship Your First Managed Agent" workshop just sketch something illustrative for the postmortem, or skip charts?**

Neither is allowed. Anthropic's postmortem-report skill for that workshop requires at least one chart drawn from real data, and the agent has to compute it in its own script from the log file at `/mnt/session/uploads/app.log`. The skill suggests p99 latency (the 99th-percentile response time) or error rate per minute for each paged service, though those are examples rather than the only choices. Whatever the chart shows, the deploys must be marked on it.